After a first meeting about an office move, a facilities manager has notes where half the tasks have no clear owner and one date ends in a question mark. He fears a polished schedule could hide guesses that he won't notice for weeks.

When Claude Cowork builds a project plan from kickoff notes, Anthropic's Claude Cowork product guide recommends asking explicitly for an ambiguity list, meaning a list of the places where the notes were unclear. The suggested wording is "flag anything you had to guess."

The guide's reasoning is about time: resolving five clarifying questions up front is faster than catching invented details later. The manager adds that phrase to the end of his request for milestones, owners and a timeline, then works through the flagged items before circulating the plan.